**Cleaning up duplicated marketplaces**

Months ago, Raj copied every company plugin marketplace into the design team's permission policy, the group-specific settings in the Enterprise Admin Console for Claude Desktop 3P. The designers should simply get all of the company's marketplaces, and he is tired of maintaining two lists.

One update fixes it. In the policy's **Plugin marketplaces** list, Raj selects the **Also include the organization’s marketplaces** checkbox, removes the copies from the policy's list, and clicks **Save changes**.

Removing the copies matters. If the same marketplace is in both the policy's list and the organization-wide list, the group gets that marketplace with the settings from the policy's list. A copy should stay in the policy only if the group needs different settings for that marketplace. The designers need different settings for one marketplace, so Raj keeps that single copy and deletes the rest.